Whether a transcript is needed immediately or can arrive asynchronously largely separates the two ways of calling Zoom Scribe. An archive, a long recording or a large set of files suits `POST /jobs`, with status checks or a webhook afterwards; this is batch mode. A single short file in an interactive interface suits `POST /transcribe`, which answers synchronously with JSON; this is fast mode. The partner-built Zoom plugin in the anthropics/knowledge-work-plugins repository lays out both modes in its Scribe skill.